The Claude 1 and Instant models reached retirement on the Claude Platform on November 6, 2024; the deprecation of the Claude 1 models had been announced on September 4, 2024. A separate group followed in the new year. On January 21, 2025, Anthropic announced the deprecation of Claude 2, Claude 2.1, and Claude Sonnet 3.